Olena manages a coworking space, where the paperwork varies from week to week: a lease for a private office, a deal with a coffee supplier, a house policy that staff must acknowledge. She asks whether one e-signature tool inside Claude can cover such different documents. The listing for the Jotform Sign plugin for Claude names eight groups of use cases. They are employment contracts and onboarding documents; client agreements and service contracts; NDAs and confidentiality agreements; consent and waiver forms; sales proposals and approval workflows; vendor and partnership agreements; rental and lease agreements; and internal approvals, policies, and acknowledgments. Olena's lease, supplier deal and house policy each match one of those groups, so she can ask Jotform Sign to generate each one from a prompt.